# Troubleshooting: should a failed IP allowlist replace be retried?

**Applies to:** `POST /v1/organizations/ip_allowlist` in the Claude API, which replaces an organization's list of accepted address ranges. It belongs to the IP Allowlist API, a beta for Claude Enterprise and Claude Console organizations that excludes organizations managed through a cloud provider.

**Start with the code.** The endpoint puts its specific error code in the response body at `error.details.error_code`. It can return the general HTTP errors as well. The status alone is not enough, because two different codes share `409`.

**`409` with `ip_allowlist_busy`.** Other changes to the organization were under way, and nothing was saved. Repeat the request.

**`409` with `ip_allowlist_version_mismatch`.** The list has changed since the read or replace that supplied your `ip_ranges_version`, and your request would have changed it. Nothing was saved. Resending the same body won't resolve this. Read the list again, apply your edit to what you receive, and submit it with the new version.

**`403` with `ip_allowlist_changes_disabled`.** Anthropic sets this organization's allowlist, and only Anthropic support can change it. Take the change to support instead of retrying.

**An error appears, yet the list shows the new ranges.** An SDK can retry a request on its own, so the error you see may follow an earlier attempt that was applied. Before retrying, wait a few seconds and read the list. If it already holds the ranges you intended, the change went through and needs no further request.